A mobile game studio is building a release-notes writer. The developer has told her agent the address of GitHub's tool server and now wonders what else is needed for the agent to use what that server offers.

In Claude Managed Agents, this takes two entries on the agent. `addMcpServer` declares the MCP server, an external tool provider, under a name. An MCP toolset, added with `addTool`, gives the agent that server's tools. Its `mcpServerName` matches the declared `name`. The Java SDK code, in the `beta()` namespace:

```java
var agent = client.beta().agents().create(AgentCreateParams.builder()
    .name("Release Notes Writer")
    .model(BetaManagedAgentsModel.of("claude-opus-5-6"))
    .addMcpServer(BetaManagedAgentsUrlMcpServerParams.builder()
        .name("github")
        .url("https://api.githubcopilot.com/mcp/")
        .build())
    .addTool(BetaManagedAgentsMcpToolsetParams.builder()
        .mcpServerName("github")
        .build())
    .build());
```

The string `"github"` appears twice because it links the two. Both `BetaManagedAgentsMcpToolsetParams` and `BetaManagedAgentsUrlMcpServerParams` are imported from `com.anthropic.models.beta.agents`.